Fable, Mythos and Haiku models are supported by Claude Managed Agents (beta) alongside Opus and Sonnet. Fable has three supported IDs: `claude-fable-5-2`, `claude-fable-5-1` and `claude-fable-5`. Mythos has four: `claude-mythos-5-2`, `claude-mythos-5-1`, `claude-mythos-5` and `claude-mythos-preview`. Haiku has two, `claude-haiku-5-5` and the dated ID `claude-haiku-4-5-20251001`.